Sofia teaches an online bookkeeping course and needs the words for a single web page that persuades visitors to sign up. She has no testimonials collected yet and doesn't know where they would go.

Landing page copy is one of the content types in the draft-content skill, from the marketing plugin in Anthropic's anthropics/knowledge-work-plugins repository. The skill calls for a headline and subheadline, hero section copy, and value propositions written as 3-4 benefit-driven bullets or sections. Social proof is handled as a placeholder: Claude suggests where a testimonial or stat should be placed, so Sofia can add real ones later.

The draft also includes primary and secondary CTAs (calls to action) and suggestions for an FAQ section. For search engine optimization, Claude is to suggest a meta title and a meta description.